`/rewind` is a Claude Code command that rolls the session back to an earlier point in the conversation, and the rollback includes the file changes Claude made along the way. It acts as an undo button for the whole conversation. The command goes with checkpointing, which is automatic in Claude Code, so you have nothing to set up before you use it.

```
/rewind
```